**From raw query counts to a fine-tuned query model**

Before a query can be mapped to a reference with scArches (single-cell architecture surgery), its genes must match the reference's. A copy of the query is subset to `reference_model.adata.var_names`, and `X` is copied to `layers["counts"]`. The SCVI or SCANVI class, held in `ModelClass`, then builds the query model, which is trained with weight decay set to 0.0:

```python
ModelClass.prepare_query_anndata(adata_query, reference_model)
query_model = ModelClass.load_query_data(adata_query, reference_model)
query_model.train(max_epochs=max_epochs, plan_kwargs={"weight_decay": 0.0})
```

In the scvi-tools skill of Anthropic's bio-research plugin, this sequence runs inside the function `map_query_to_reference`.